**`meeting_chat_interface.h` (Zoom Windows Meeting SDK)**

`meeting_chat_interface.h` declares chat in the Zoom Windows Meeting SDK, according to the partner-built Zoom plugin's architecture guide. It holds the listener interface `IMeetingChatCtrlEvent`, which has the callback `onChatMsgNotification`, and the controller interface `IMeetingChatController`, which has `SetEvent` for registering a listener and `SendChatTo` for sending a message. Both interfaces have further methods that the guide does not list.

```cpp
class IMeetingChatCtrlEvent {
    virtual void onChatMsgNotification(IChatMsgInfo* chatMsg) = 0;
    // ... more methods
};

class IMeetingChatController {
    virtual SDKError SetEvent(IMeetingChatCtrlEvent* pEvent) = 0;
    virtual SDKError SendChatTo(const wchar_t* receiver, const wchar_t* content) = 0;
    // ... more methods
};
```